**Translation drill: one pair of Claude betas, six targets**

The instruction for every item is the same: enable two betas, called `feature1` and `feature2` here. A beta is an experimental Claude API feature that a request must opt into by name. Write your version first, then compare.

**1. Claude Go SDK.** Start from `client.Beta` and set the typed field:

```go
Betas: []anthropic.AnthropicBeta{"feature1", "feature2"}
```

**2. Claude C# SDK.** The namespace is again `client.Beta`, with a capital letter, and the names are assigned to `Betas`:

```csharp
Betas = ["feature1", "feature2"]
```

**3. Claude Rust SDK.** Call `client.beta()` as a method. One name would use `.add_beta()`; two fit in a single call:

```rust
.betas(["feature1", "feature2"])
```

**4. Claude Java SDK.** Java also reaches the namespace through the method `client.beta()`, and it chains one `.addBeta()` per name:

```java
.addBeta("feature1").addBeta("feature2")
```

**5. Raw HTTP to Claude Models on Google Cloud (Google managed).** Join the names with a comma in one header:

```http
anthropic-beta: feature1,feature2
```

An answer with two `anthropic-beta` lines is wrong for this target. The platform reads one such header and ignores the others, so a beta placed in an extra header never takes effect.

**6. Amazon Bedrock's InvokeModel API.** No header is the right answer here, because InvokeModel looks for beta names in the request body. Give each name its own element of the `anthropic_beta` array:

```json
"anthropic_beta": ["feature1", "feature2"]
```

The body field is spelled with an underscore, whereas the header has a hyphen. Before running items 5 and 6, confirm that the platform accepts both betas, as support varies by platform.